Seeing only ordinary channels and workspaces when listing where a Claude Tag Bundle is attached doesn't rule out an unsupported attachment. The Bundle could also be attached to a project or to an entire Enterprise Grid, which would make most changes return `400` with `bundle_attachment_not_supported`. Such attachments might be absent from the list in the Claude Tag API (beta, Claude Enterprise organizations only) because most of them lack the object being listed, the Bundle target.